**Troubleshooting: a Plugins API upload failed with a `5xx` and `x-should-retry: false`**

**Symptom.** A Create a plugin or Create a version request to Claude Platform's Plugins API returned a `5xx` other than `503` with `error_code: "registration_pending"`, and the response carries the header `x-should-retry: false`.

**What the header means.** It warns only against repeating the request without a check. The checks for whether an upload was stored still apply to both endpoints. After a `5xx`, the upload might have been stored, just as it might after a lost response or an error that could follow your own retry, so your next job is to learn what the first attempt left behind.

**If the request was Create a plugin.** Resending is itself the check, because a marketplace normally allows a given name for only one plugin. A success means the first attempt almost certainly stored nothing, and you can use the new response. A `409 plugin_name_taken` means you need to check whether your own earlier attempt made the plugin.

**If the request was Create a version.** List the plugin's versions and look for one of yours that is newer than the `latest_version_id` recorded before the upload. Use it if it exists. If not, upload again, accepting that two identical versions result should the first attempt turn out to be stored.

**If uploads keep failing.** Wait with backoff between uploads. Choose a limit of your own, and when you reach it, stop and contact support with the `request_id`.